The stall signal in `/claude-api hillclimb`, the workflow for improving a Claude-powered app against a fixed eval, has three parts. It spans two or three consecutive rounds. In each of them the test score fails to clear the noise band, the range that run-to-run variation alone could explain. The changes made in those rounds were also ones that should have helped. When all three parts are present, content iteration stops and the next round goes to categorizing the failures that remain.